**Sending the first billed request right after the code exchange**

An onboarding flow finishes the code exchange and, three seconds later, sends a request billed to the newly linked customer. Normally it succeeds, but in linked billing (Claude Platform OAuth, beta) a brand-new connection sometimes needs about 10 seconds, even with the status at `connected`. Here the flow should wait roughly seven more seconds and resend once. This brief wait applies when the early refusal from the Claude API is 403 `user_profile_billing_not_authorized`.